Amara, a data analyst at a university admissions office, has checked the query behind an "enrolled students" chart and confirmed that it is correct. She wants it marked as the official version so that Claude can reuse it in new dashboards.

In Claude Data she does this by certifying the query, a beta feature open to anyone with write access to the Data artifact:

1. Open the chart's query and edit it.
2. Turn on "Certify query."
3. Add any instructions for Claude in "Additional context."
4. Click "Test."
5. Click "Publish."

The status isn't immediate, because the query shows as certified after a check finishes. Certified queries are on by default on Team plans and off by default on Enterprise plans.